Long brainstorming sessions in a podcast-scripting tool on Claude Fable 5.2 began failing with 400 errors after the team added two space savers. One replaced old turns with a summary and resent the last six turns word for word. The other wrote a summary in a background job and swapped it in a few turns later.

Both collide with preserved thinking, the Claude API check that ties each `thinking` block's `signature` to the system prompt, tools and messages that came before it. The turns kept verbatim fail because their thinking was produced with the full history present. The delayed swap fails the same way for every turn produced above the swap point. These client-side schemes, keep-tail compaction and background compaction, have no append-only form (one that leaves already-sent content unchanged) without the `compact-2026-09-04` beta, which provides on-demand compaction.